# Questions and answers: running Claude Code's Bash sandbox on Linux or WSL2

Bash sandboxing places Claude's shell commands in a sandbox with limits on writes and reachable hosts.

**Chromium exits with `No usable sandbox!`. What should Claude do?**
It should start Chromium with `--no-sandbox`. This error can occur in sandboxed commands on Linux and WSL2, and the flag disables Chromium's own sandbox for web content.

**Git reports `Unable to create '…/index.lock'`. Why?**
Check where you launched Claude Code. Launching from a subfolder of the repository can put `.git` outside the folders that sandboxed commands may write to. Start Claude Code again from the repository or worktree root.

**My signed commit fails with `gpg: signing failed: No secret key`.**
The `~/.gnupg` folder is hidden from sandboxed commands by default. Run `git commit` yourself in your own terminal, or accept an unsandboxed retry when Claude offers one.

**Where did these empty read-only files in my project come from?**
On Linux and WSL2 they are placeholders, also known as sandbox mask files. During a sandboxed command, a 0-byte read-only file can appear at a denied path that had no file yet, for example a protected path.

**Why is one still there after the command ended?**
A placeholder can be left behind. One cause is moving the session to the background while a sandboxed background command is still running. Until you delete it, attempts to create a file or folder with that name can fail, in this session or a later one.

**How do I clear them?**
Go to the folder where the session started and run `claude doctor`. After that, remove the mask files that remain.